`agents->create` and `sessions->create`, both under `$client->beta` in the Anthropic PHP SDK, are the two calls of the smallest Claude Managed Agents flow, and they run in that order. The first stores a reusable, versioned agent. The second starts a session pointing at that agent. Agents persist, so in production the first call belongs in setup rather than the request path. Here `$environment` is an environment created earlier.

```php
$agent = $client->beta->agents->create(
    name: 'Coding Assistant',
    model: 'claude-opus-5-6',
    system: 'You are a helpful coding assistant.',
);

$session = $client->beta->sessions->create(
    agent: $agent->id,
    environmentID: $environment->id,
);
```